Marek builds the customer portal for a car rental firm. As soon as a shared support session begins, the portal should show a code that the customer can read to the agent over the phone, and it should record which session this was. The `sessionStarted` event of the Zoom Cobrowse SDK carries both values, according to the API reference in the Zoom plugin for Claude:

```javascript
cobrowse.on('sessionStarted', (session) => {
  // session.pin - PIN for agent to join
  // session.sessionId - Unique session ID
});
```

The callback receives a session object. Its `session.pin` is the PIN the agent uses to join, so that is the value Marek displays. Its `session.sessionId` is the unique session ID, which he keeps for his record. The `cobrowse` object comes from `new ZoomCobrowse(config)`.